A tool schema that the Java client refuses has not yet been judged by the Claude API's own rules. The Anthropic Java SDK applies a local check to schemas derived from tool classes, and that check only approximates the API's supported subset of JSON Schema. `pattern` and `default` are two keywords that the local check turns away. To let the API do the checking for a particular tool class, such as an application's `LookupOrder`, pass `JsonSchemaLocalValidation.NO` after the class when calling `addTool()` on the beta `MessageCreateParams` builder.

```java
MessageCreateParams.builder()
    .addTool(LookupOrder.class, JsonSchemaLocalValidation.NO)
```